**`POST /users/{userId}/webinars`**

```bash
POST /users/{userId}/webinars
```

This is the Zoom REST API endpoint that creates a webinar, as listed in the webinars reference of the partner-built Zoom plugin in the anthropics/knowledge-work-plugins repository. Its one path placeholder is `{userId}`, so the path holds a user ID rather than a webinar ID. That sets it apart from the endpoints for getting, updating and deleting a webinar, which use `/webinars/{webinarId}`.